Taking a product from idea to release involves databases, backend logic, mobile deployment, App Store submission and payments, which is far more than a snippet of generated code provides. Anthropic's customer case study describes an agent that carries all of these steps as one end-to-end workflow for people who do not write code. That agent is the product of Anything, a software startup, and it is powered by Claude together with the Claude Agent SDK.